**Q: I'm new to Zoom development and want to sell one app to lots of companies. Does the Claude Zoom plugin have anything for that?**

It does. The partner-built Zoom plugin in the `anthropics/knowledge-work-plugins` GitHub repository includes a Marketplace Publishing & ISV Guide, filed among the use cases of its `general` skill. The guide covers building multi-tenant applications for the Zoom App Marketplace, meaning one app that serves many customers. It also covers handling multiple customer accounts and the app review process.

Three of the plugin's skills are listed as needed for this work: `general` for app configuration, `zoom-rest-api` for multi-tenant API calls, and `webhooks` for per-customer event handling.